**If versions under `slab/` can never be hard-deleted, won't old ones pile up in our EFS bucket forever?**

They won't. In the Enterprise Frontier Safeguards (EFS) CloudFormation template for a customer-held Amazon S3 bucket, the statement `NobodyHardDeletesSlabVersions` blocks requests only. It denies `s3:DeleteObjectVersion` to every principal under `slab/*` and `safeguards-data/slab/*`, while the bucket's lifecycle rules go on removing versions. The template expires noncurrent versions under both prefixes after 3 days.

```yaml
- Sid: NobodyHardDeletesSlabVersions
  Effect: Deny
  Principal: "*"
  Action: s3:DeleteObjectVersion
  Resource:
    - Fn::Sub: "${RetentionBucket.Arn}/slab/*"
    - Fn::Sub: "${RetentionBucket.Arn}/safeguards-data/slab/*"
```

The principal is `"*"`, so your own users and roles are refused just as Anthropic's roles are. When you want to empty the bucket, take this statement out of the bucket policy first.